**Bad hostnames, stray keys and non-object values**

An operator who writes `https://registry.terraform.io` in a Claude Code plugin's `signals.hosts` array has included a scheme, and a port or path would be just as invalid; the correct entry is the bare hostname `registry.terraform.io`. A misspelled or otherwise unrecognized key under `relevance` or `relevance.signals` in `marketplace.json` is milder and only draws a warning. Setting `relevance` to something other than an object is also caught. The tool that rejects, warns about and flags these cases is `claude plugin validate`.